Network architectures, also called peer-to-peer systems, are an emerging multi-agent pattern covered in Anthropic's "Building Effective AI Agents" guide. They eliminate hierarchical bottlenecks through many-to-many communication, in which any agent can communicate directly with any other agent. The guide cites early benchmarking showing that "swarm architecture slightly outperforms supervisor architecture across the board," and it attributes the result to agents collaborating directly, without the translation layers that a supervising agent introduces.